Mapping precedence in the Claude Tag gateway sample (anthropics/claude-tag-wif-gateway-sample) decides which config entry applies when a verified token could match more than one. Exact subject pins under `principals` come first, so a pinned agent keeps its own services. The `organization_principals` entry, keyed by the organization's subject prefix, comes second. Last is `channel_principals`, the mapping keyed on the token's `slack_channel_id` claim.